**A short update for the sponsor**

The chief financial officer sponsoring an acquisition asks the general counsel for a short update: how far the review has gone, what could hurt the deal and what he must sign off on.

The exec-tier template of the deal-team-summary skill, in the corporate-legal plugin of Anthropic's anthropics/claude-for-legal repository, covers those points. Under its title it gives two lines, where VDR is the data room under review:

```markdown
**Status:** [On track / Issues identified / Material findings]
**Coverage:** [X]% of VDR reviewed
```

"Material findings" follows, with 3-5 at most. Each is one paragraph on what it is, why it matters to the deal and what is being done about it. "Decisions needed" lists specific choices, such as a price adjustment, indemnity ask or walk-away trigger, with who decides and by when. "Since last brief" closes with new findings, resolved findings and coverage progress.